**The predecessor record inside a Claude thinking block**

Each thinking block from a Claude model with preserved thinking, such as Claude Opus 5.6, records the block it was produced after. That record links the blocks into a sequence. On the Claude API you may send a conversation without its oldest thinking blocks, without its newest, or with none at all. Cutting blocks from the middle is not allowed, because the gap makes the blocks after it invalid. Even a permitted omission has a price: Claude no longer has the reasoning those blocks held.